A manager, a context and items are three of the roles that the Zoom plugin's `contact-center/ios` skill describes when it summarizes the surface of the Zoom Contact Center SDK for iOS. Each role maps to one name. Items are represented by the type `ZoomCCItem`, and the context has the type `ZoomCCContext`. For the manager object, the skill, kept in Anthropic's `anthropics/knowledge-work-plugins` repository, names `ZoomCCInterface.sharedInstance()`.